**Having Claude operate a screen, cursor and keyboard input**

A developer who wants Claude to read what appears on a display, move the cursor, click, and enter text, as a person at the machine would, is looking for the feature Anthropic calls computer use. It ships with Anthropic's new Claude models and is in beta. Only commercial customers working through the Anthropic API can use it at present, and it works once a developer has built it and turned it on.